A small script that prints one line per event, with the event's type followed by its ID, has no need to hold a stream open to a Claude Managed Agents session. It can ask for the events in a request and iterate over what comes back. With the TypeScript SDK:

```typescript
const events = await client.beta.sessions.events.list(
  session.id,
);
for (const event of events.data) {
  console.log(`${event.type}: ${event.id}`);
}
```

The loop runs over `events.data`, where `event.type` and `event.id` are available on each item. This polling call, in the beta namespace, is `client.beta.sessions.events.list`.